# Choosing copy or link mode for a Claude Code command plugin

A `command` plugin source in a Claude Code marketplace runs a shell command that prints the absolute path of a plugin directory. The `mode` field tells Claude Code what to do with that directory: `copy` duplicates it, and `link` uses it where it sits. Leaving `mode` out gives you `copy`.

**Pick `copy` when the directory fits the limits.** An install in copy mode fails if the directory exceeds 256 MiB or holds more than 20,000 entries. Within those limits, Claude Code copies the files into the plugin cache and computes the plugin version from a hash of what it copied. Your tool is free to delete or rewrite its output once the command has exited. If the command runs again and yields identical files, the plugin counts as up to date.

**Pick `link` when the directory is too large to copy**, for example a rendered SDK export. Claude Code puts one link per top-level entry of the printed directory into the plugin's cache entry and loads the files in place. No files are copied or hashed, and the size limits are not enforced.

**Pick `copy` on Windows.** Claude Code refuses to install a link-mode plugin there, so declare `"mode": "copy"`.

Versioning is the main tradeoff:

| | `copy` | `link` |
| :- | :- | :- |
| Version derived from | Hash of the copied files | Real path of the printed directory and its top-level entries |
| Edit to a file inside `skills/` | Changes the version | Does not change the version |

Because link mode ignores what is inside the top-level entries, a tool that uses it should print a different path whenever it has new content to deliver.